# Comparison: Audit, Brand Extraction and Financials Review in Carta Investors

Three components of Carta Investors, a Claude marketplace plugin, each deal with a different body of material. Two are skills and one is a slash command.

| Component | Type | Material | What it does |
|---|---|---|---|
| `carta-audit` | Skill | A fund's audit documents on Carta | Handles requests to start or set up an audit and to download, export or zip the documents |
| `carta-brand-extraction` | Skill | A firm's website and/or a deck or PDF it already has | Captures the brand, shows a brand board and saves it to Carta |
| `/portco-financials-and-kpis-review` | Command | A financials extraction session | Opens the session for review and publishes it |

The audit skill names its users: an auditor or a GP (general partner). Either could reach it by writing "which funds can I audit" or "start my audit", two of its listed trigger phrases.

Brand extraction brings in material that the firm already has. From that material it picks out colors, fonts, logo and imagery. The resulting brand board comes in any of four formats: HTML, PDF, PPTX or React.

The command differs in how it is entered. Whereas the audit skill responds to trigger requests, `/portco-financials-and-kpis-review` is a deterministic entry point. It leads into the review route of another skill, `carta-portco-financials-and-kpis`.